# Troubleshooting: Claude Code doesn't run a Jupyter cell in VS Code

**Applies to:** the Claude Code CLI connected to the Claude Code VS Code extension, using `mcp__ide__executeCode`, the tool that runs Python code in the active Jupyter notebook's kernel.

**Symptom: the tool can't execute anything.**
Check its three prerequisites:

* A notebook is active in VS Code.
* A Python kernel is available for it.
* The Jupyter extension, `ms-toolsai.jupyter`, is installed.

**Symptom: a new cell appeared, but it never ran.**
Each call has two steps. The code is first added as a new cell at the end of the active notebook. A Quick Pick menu in VS Code then asks you to choose **Execute** or **Cancel**. Choosing **Cancel** or pressing `Esc` means that nothing runs. Look at the VS Code window for the menu, and select **Execute** if you want the code to run.

**Symptom: the menu still appears although the tool is allowlisted.**
This is the intended behavior and not a fault in your hook. The Quick Pick confirmation and `PreToolUse` hooks are separate mechanisms. Allowlisting `mcp__ide__executeCode` gives Claude permission to propose a cell run, while your answer in the Quick Pick is what allows the run to happen. The tool has no way to execute code silently, so expect the question on every call.